**Should I take output tokens from the last result only?**

*For `total_cost_usd` I keep only the last result of a Claude Agent SDK `query()` call. I figured `usage.output_tokens` works the same way in TypeScript. Right?*

No, these two fields behave differently. `total_cost_usd` is a running total for the call, but each result's `usage` covers only that result's turn, and only the main agent loop. A single call can emit several results, for example one per user turn in streaming input mode, so you add them:

```typescript
if (message.type === "result") {
  resultOutputTokens += message.usage.output_tokens;
}
```

Initialize `let resultOutputTokens = 0` before the loop. The sum excludes subagent tokens; `modelUsage` on the result includes them, per model, as a running total. Some error results underreport: `error_max_budget_usd` leaves out the response that crossed the budget, and a crash can zero `usage`.